The lead-finder skill, part of Anthropic's Small Business plugin in the anthropics/knowledge-work-plugins repository, builds lists of look-alike companies, meaning companies that match a customer profile. It has two ways of sourcing them. Apollo is the primary path and is used when the owner has it connected. Web research is the second path, used when Apollo is not connected. The skill's sourcing guide states that both paths produce a real list.